# Worked example: finding the newest workspace entry of a telemetry destination on Google Cloud

An administrator whose organization uses Claude on Google Cloud (Anthropic managed) wants to see the most recent entry on a telemetry destination's workspace list.

The endpoint for the job is List Telemetry Destination Workspaces, `GET /v1/organizations/telemetry_destinations/{destination_id}/workspaces`. It returns the workspaces on the destination's list with the newest entry first, so the answer is the first element of the first page.

On Google Cloud (Anthropic managed), that path is appended to a prefix on `claude.googleapis.com` that contains the project, the `global` location and `claudeOrganization/invoke`. The bearer token comes from `gcloud auth application-default print-access-token`:

```bash
curl https://claude.googleapis.com/v1/projects/$ANTHROPIC_GOOGLE_CLOUD_PROJECT/locations/global/claudeOrganization/invoke/v1/organizations/telemetry_destinations/$DESTINATION_ID/workspaces \
    -H 'anthropic-version: 2026-10-21' \
    -H "Authorization: Bearer $(gcloud auth application-default print-access-token)"
```

Anthropic's example of a successful (200) response, with placeholder values, looks like this:

```json
{
  "data": [
    {
      "created_at": "2019-12-27T18:11:19.117Z",
      "telemetry_destination_id": "telemetry_destination_id",
      "type": "telemetry_destination_workspace",
      "workspace_id": "workspace_id"
    }
  ],
  "next_page": "next_page"
}
```

The administrator reads the first object in `data`. Its `workspace_id` names the workspace, `telemetry_destination_id` names the destination, and `created_at` is a timestamp. The `type` field holds the string `"telemetry_destination_workspace"`. Because the ordering puts the newest entry at the top, no sorting and no further pages are needed to answer this question.